A supervision model set by the professor during setup governs what may leave a law school clinic that uses Anthropic's clinic plugin, according to the plugin's README. Before that point, the software supplies only a scaffold, a student does the reasoning, and a supervising attorney checks the result. Outputs are drafts awaiting student analysis and attorney review, and they are marked, gated and logged. This is the operating rule of Claude for Law School Clinics, found in the anthropics/claude-for-legal repository.